**My first call to Claude in Microsoft Foundry came back with `Invalid API key`. I copied the key from a chat message and can't work out where the real one is shown.**

Verify the key against the value in the Foundry portal. Go to **Build** > **Models**, open your deployment, and look at its **Details** tab, where the API key is displayed. The same check applies when the error reads `401 Unauthorized`, since both are authentication errors from Claude in Microsoft Foundry. If your application authenticates with Microsoft Entra ID tokens instead of an API key, check the token: make sure it is valid and has not expired.